Cost estimates for a rescued request should count both models. Take a call in which Claude Fable 5.2 has started producing output when it declines, and `claude-opus-4-8` then completes the job. Normal rates apply to the interrupted attempt, while the second run is priced at the rates of `claude-opus-4-8`, with the Claude API repricing the cache automatically. This two-part charge is how the beta server-side `fallbacks` parameter is billed. The normal-rate statement concerns mid-stream declines only, and a refusal before any output should be checked against Anthropic's refusal billing rules.